**Who reviews flagged cases?** is one of the settings in **Policy for new workspaces**, the organization-wide policy for Enterprise Frontier Safeguards (beta) on Claude Platform. Under it, you require that Anthropic Human Review is on or off for new workspaces. The same policy can also require customer-owned storage, meaning your own bucket, or a customer-managed key, meaning an encryption key from your own key management service. It can go further and name a specific bucket or a specific key.